**The gap between changing a retention period and its effect**

Idle sessions remain at risk for a while after an administrator lengthens `chatSessionRetentionDays`, `taskSessionRetentionDays`, or `codeSessionRetentionDays`, because Claude Desktop on third-party (3P) may go on using the previous value until the new one arrives. Users don't have to restart the app for it to take effect. For devices configured by an MDM profile, the gap closes when the updated profile lands on the device. For devices configured from a server, it closes at the running app's next configuration check, which by default comes every 10 minutes.